`stream.get_final_message()` returns the finished response from a Messages API stream in Python. It is called once a stream started with `client.messages.stream(...)` has ended:

```python
response = stream.get_final_message()
```

The result is the same kind of object that `client.messages.create(...)` returns, so the rest of a tool loop stays as it was. A Claude Academy lesson showed this in September 2026 with Claude Sonnet 5 (`claude-sonnet-5`), and results may differ on newer models.